**Rotate secret**, under **Request signing** in the Inference hooks settings for Claude Enterprise, replaces the secret that signs requests sent to the organization's AI security server. For an organization without a secret, the button is labeled **Generate secret** and creates the first one. The cutover is immediate. The new secret is shown a single time, the old one can't be retrieved anymore, and no request carries signatures from both secrets, so no overlap period exists.